**My strict URL validator rejects `"back"` and `example.com/pricing` as malformed. Are those bad inputs from Claude's browser toolset?**

Both are valid values for the `url` parameter of `navigate` in the browser use tool (`browser_toolset_20260801`), so your validator is running too early. Work in this order:

1. Accept `"back"`, `"forward"`, and `"reload"` as history keywords.
2. Treat a URL that has no scheme as `https://`, which turns your example into `https://example.com/pricing`.
3. Parse the URL and return an error result for any scheme other than `http` or `https`.

One check comes later. After redirects, compare the host against your domain allowlist again in the same handler, because the page the browser lands on may differ from the one requested.